**Q: I heard Claude Code 2.1.332 made Glob faster on every platform. True? And did Linux get anything?**

The Glob speedup is narrower than that. In Claude Code 2.1.332 it applies to large local folders on Windows machines with 6 or more CPUs. On those machines, folders are walked in parallel, and a search that stops at its time limit now lists what it found.

Linux received a different improvement. When images can't be read from the clipboard, the Ctrl+V message names the package to install, which is `wl-clipboard` or `xclip`.